The login Keychain is where Claude Code saves credentials on macOS. The Keychain can reject the write, for example when it is locked in an SSH session or when its password is out of sync with your account password. Claude Code then saves your login to the plaintext file `~/.claude/.credentials.json` instead. One kind of sign-in does not complete in that state: a Console login that creates an API key fails until the Keychain is writable again.